Checking in or out of a Zoom workspace reservation uses `workspace:write:events`, a scope separate from the reservation ones. Booking, changing and removing a reservation use `workspace:write:reservation`, `workspace:update:reservation` and `workspace:delete:reservation`. Fetching by reservationId uses `workspace:read:reservation`, and a workspace's reservations come through `workspace:read:list_reservations`. All of these OAuth scopes have `:admin` forms, while fetching a user's reservations is given only `workspace:read:list_reservations:admin`. The Zoom plugin (Anthropic's knowledge-work-plugins repository) lists them under Workspaces in its granular-scopes reference.